An architecture studio's agent calls a tool that renders floor plans. Ravi, who maintains it, has been describing each picture in words and prefixing failures with "FAILED:" so that they stand out.

Neither workaround is needed in Managed Agents (beta) on the Claude API. Both tool result events, `user.custom_tool_result` for custom tools and `user.tool_result` for agent-toolset tools, take an optional `content` array. It can hold text, image, document or search result blocks, so a rendered plan can be returned as an image block. Both events also take an optional `is_error` boolean that marks whether the tool execution resulted in an error.

When a render fails, Ravi posts this to `POST /v1/sessions/{session_id}/events`:

```json
{
  "events": [
    {
      "type": "user.custom_tool_result",
      "custom_tool_use_id": "<id of the agent.custom_tool_use event>",
      "is_error": true
    }
  ]
}
```

The `user.tool_result` event is only valid on `self_hosted` environments.